A wedding-planning app handles nearly everything for the venue group that licenses it, so the group's IT lead forwards a newly arrived safety item with a short note: "Can you reply to this for us? I'm out next week."

The app's developer can't. The venue group holds its own bucket under Enterprise Frontier Safeguards (EFS) on Claude Platform, and the item is a Safety Case. With a customer-held bucket, the platform company has no way to respond for the customer. The venue group answers it with a response file. On Google Cloud Storage, that file goes in the customer's own folders.

A Safety Case has a 7-day response period. If the absence means the group needs more time, it has to tell the app's developer before that period ends. Otherwise someone at the venue group should prepare the response file within the 7 days.